# Questions and answers about GitHub access through Claude Tag Bundles

**Where does the access apply?**
A Claude Tag Bundle gives Claude access to GitHub repositories in the places where the Bundle is attached in Slack. That is how Claude comes to work with a particular team's code from Slack.

**Can my own systems control which repositories a Bundle holds?**
Yes. The Claude Tag API reads and replaces a Bundle's repositories. It is a beta API, with the beta header `experimental-claude-tag-2026-10-21`, and only Claude Enterprise organizations can use it.

**Is the API worth using for a single edit?**
No. Make a one-time change by editing the Bundle in claude.ai. The API suits three situations: the set of repositories Claude may use from Slack is kept under version control, a pipeline grants or removes a team's repositories, or Claude should read a repository without writing to it.

**Does a repository need to be in both lists for Claude to read and write it?**
No. Every Bundle has two lists, one for write access and one for read-only access, and write access already includes reading. A typical split places an app's repository in the write access list and the documentation repository in the read-only list, so Claude can change the first and only consult the second.

**If a repository is in the read-only list, is it protected from writes everywhere?**
No. The list limits what that one Bundle grants. In any channel where a different Bundle grants write access to the same repository, Claude can still write to it. Suppose one Bundle lists `acme/docs` as read-only and a second Bundle lists it for write access: in a channel where the second Bundle applies, Claude can write to `acme/docs`.